Diego maintains error tracking for a mobile app and has installed the Sentry CLI in his agent's sandbox. The tool needs an API key before it can do anything useful, and he wants to know what to set up.

In Claude Managed Agents, he registers the key in a vault, the secure store for environment variables and credentials. The registration has three parts: the API key itself, the environment variable name, and the domains the key can reach. After that, CLIs installed in the agent's sandbox can use it to make authenticated API calls. The domain list matters because the real key is attached only to requests going to domains he allows. Environment variables in vaults launched in public beta, and Sentry's CLI is among those Anthropic lists as working this way.